**Lab exercise: look at the JSON that a version 2 Go client receives**

*Goal.* Print a Claude API response in raw form with the Anthropic Go SDK, and work out which API version the request used.

*Setup.* With Go 1.25 or later and `ANTHROPIC_API_KEY` set in the environment, run `go get github.com/anthropics/anthropic-sdk-go/v2`. Then run this program:

```go
package main

import (
	"context"
	"fmt"

	"github.com/anthropics/anthropic-sdk-go/v2"
)

func main() {
	client := anthropic.NewClient()
	message, err := client.Messages.New(context.TODO(), anthropic.MessageNewParams{
		Model:     anthropic.ModelClaudeOpus5_6,
		MaxTokens: 1024,
		Messages: []anthropic.MessageParam{
			anthropic.NewUserMessage(anthropic.NewTextBlock("Say hello in French.")),
		},
	})
	if err != nil {
		panic(err)
	}
	fmt.Println(message.RawJSON())
	fmt.Println(message.JSON.ID.Raw())
}
```

*Questions.*

1. How do the two printed values differ?
2. The program never names an API version. Which one applies?
3. What would have to change for the program to use a later API version?

*Answers.*

1. `message.RawJSON()` is the entire response as JSON text. `message.JSON.ID.Raw()` is the raw JSON for one property. `ID` is defined on the response struct, so it has its own entry under `JSON`, and any other defined property is read by calling `Raw()` on its entry in the same manner.
2. No request to the Claude API goes without an API version, and the Go SDK uses whichever was current when its major version was released. The import path ends in `/v2`, the module path of version 2.0.0. That release was the first to use `2026-10-21`, so this request uses `2026-10-21`.
3. The SDK dependency would have to move to a new major version. That upgrade is the way a Go project changes API version.